**The /hooks menu review in Claude Code**

The `/hooks` menu is where direct edits to Claude Code hook configuration files must be reviewed before they take effect. The safeguard exists because hooks execute arbitrary shell commands with the user's permissions, and it prevents malicious code from silently adding hooks to a configuration. The review does not reduce what an approved hook can do: once the user configures and approves a hook, it runs at that user's permission level.